A risk detection check in self-hosted Claude Managed Agents sends the content of recent agent sessions to your inference provider. Those calls are billed to you. Timing matters for the first check in particular, because it starts immediately after you finish turning the feature on in the console with **Turn on for all agents**. Risk detection pricing describes what the checks cost.